A game studio moved its level-balancing agent from Anthropic's containers onto its own build machines. Since then, the balance reports no longer arrive, though the prompt still says to save them in `/mnt/session/outputs/`.

The studio is using a self-hosted sandbox in Claude Managed Agents (beta), an environment with `config: {type: "self_hosted"}`. The agent loop stays on Anthropic's side, while `bash`, file operations and code run in a container that the studio controls through an outbound-polling worker. Such a sandbox has no `/mnt/session/outputs/`, and its worker doesn't upload deliverables.

Two changes restore the reports. First, choose an output directory under the working directory and name it in the agent's system prompt by its full path, telling the agent to save reports there. Second, collect the files from that directory with the studio's own code.